**Q: To see if someone's muted in a Zoom Video SDK session, I just call isMuted() on the user object, don't I?**

Not in the Zoom plugin's Linux example, where `isMuted()` is called on an audio status object obtained from the user. The session-join example in anthropics/knowledge-work-plugins handles this in `BotDelegate::onUserAudioStatusChanged`, which loops over the list of users it receives. For each one it calls `user->getAudioStatus()`, which returns an `IZoomVideoSDKAudioStatus*`. It null-checks that pointer and then calls `audioStatus->isMuted()`, printing "Yes" or "No" beside the user's name.

```cpp
IZoomVideoSDKAudioStatus* audioStatus = user->getAudioStatus();
if (audioStatus) {
    printf("[EVENT] Audio status for %s: Muted=%s\n",
          user->getUserName(),
          audioStatus->isMuted() ? "Yes" : "No");
}
```